Dana builds API integrations, so her shell profile exports an Anthropic key. She is also signed in to Claude Code with her claude.ai account, yet her attempt to continue a session from her phone fails with `Remote Control requires claude.ai subscription auth.` and then `ANTHROPIC_API_KEY is set, so this session is using API-key auth`.

Her key is taking precedence over her login, and Remote Control doesn't support API keys. Claude Code shows this message when you're signed in but an API key or token is in use, and it names the credential: `ANTHROPIC_API_KEY`, `ANTHROPIC_AUTH_TOKEN`, or an `apiKeyHelper` setting. Dana runs `claude auth login` in her shell and removes what the message named. Either variable must go wherever it is set, in the shell environment or in the `env` block of a settings file. For `apiKeyHelper`, remove that setting. Then she restarts Claude Code.